Tomasz runs a small bike repair shop and uses Claude on the Max plan. Wanting a fresh start, he cleared the stored summaries of his Claude activity. A week later he wonders whether downloading his account data would bring them back.

It won't. Those summaries are Claude monthly recaps, the reviews of topics and usage patterns offered on Free, Pro, Max, and Ultra plans. A Claude data export includes saved recaps, but recaps that you deleted aren't in it. The action Tomasz took, "Delete stored reflections" at the bottom of the recap page followed by "Delete," removes that account's stored recaps for all periods on all devices and can't be undone. His chats weren't deleted, and with memory on, a new recap may be generated the next time he opens the page. To keep a copy next time, he can export on the web or Claude Desktop before deleting.